**I'm new to Claude Code hooks. When my Notification script runs, how does it know what the notification says?**

Claude Code passes JSON describing the event, which a command hook reads from stdin. On top of the common input fields that hooks get, a `Notification` hook receives three fields of its own: `message` with the notification text, an optional `title`, and `notification_type` naming the type that fired.

```json
{
  "session_id": "abc123",
  "cwd": "/Users/...",
  "hook_event_name": "Notification",
  "message": "Claude needs your permission",
  "notification_type": "permission_prompt"
}
```

Since `title` can be missing, as it is above, write your script so it works without it. To branch inside one script, check `notification_type`.